Whether a team calls Claude through the Claude API, Claude Platform on AWS, Amazon Bedrock, Amazon Bedrock (bedrock-runtime), Claude Models on Google Cloud (Google managed), or Microsoft Foundry in its Anthropic-hosted or Azure-hosted form, it can summarize early turns and keep the latest ones verbatim. Each platform has its own model list, so the model and platform need to be checked as a pair. On all of them the feature, keep-tail compaction (beta `compact-2026-09-04`), has beta status.